**Preserving turn order across repeated fetches**

The sequence in which the Compliance API delivers a Claude Enterprise local session transcript is the order to keep. Timestamps cannot restore it, because all messages reconstructed from a single inference call are stamped with that call's time, and consecutive messages therefore often tie. To recognize the same message in a later fetch, rely on its `id`, which does not change for as long as the turn is retained. The field to avoid as a sort key is `created_at`.